What can today's models do, and where are they headed? At Anthropic's developer event planned for Tokyo on 10 June 2026, those questions were assigned to the Anthropic researchers and engineers building the models. Their topic area was named Research, and it appeared alongside Claude Platform and Claude Code as one of three areas on the Code with Claude Tokyo page.